**Which scope should a Workload Identity Federation token carry for a service that sends Messages API requests to an MCP server behind a tunnel?**

Give it `workspace:inference` or `workspace:developer`; either one is accepted. The token also has to be for the workspace in which the tunnel was created, because a Messages API request to a tunneled server must run in that workspace.

Don't confuse this with setup. For MCP tunnels on Claude Platform (research preview), which connect a workspace to private Model Context Protocol servers, the federation rule that lets the tunnel stack authenticate to the Tunnels API uses `workspace:manage_tunnels`. That scope grants no access to the Messages API, so the calling service needs one of the two scopes above.